**Where would a "confirm before sending" check go if the Go runner calls my tools automatically?**

*So our little assistant is already built on the runner, and now the team wants someone to OK each outgoing email that Claude drafts.*

Put the check in the tool's handler, the Go function that runs when Claude calls that tool. Code that already uses the beta tool runner (`BetaToolRunner`) from the Claude API's Go SDK can gate approvals there. In your case, the email tool's handler is where the approval is checked before anything is sent. If you were starting from nothing, a manual tool loop would be the usual choice for calls that need a person's approval first, but an existing runner-based program can keep the runner.